When a service issues credentials to a Claude Code session running on your infrastructure, the right ceiling is the access one coding session needs, which is not the same as the full permissions of whoever created the session. The reason is exposure: the token those credentials are derived from sits in an environment variable that every process inside the session can read and send, including tools and MCP servers. That variable is `CLAUDE_CODE_SESSION_ACCESS_TOKEN`, set in self-hosted environments (public beta, Team and Enterprise plans).